# Fixing a mistake: re-add the connector, or wait?

OAuth sign-in for an MCP server behind a Claude Enterprise MCP tunnel is configured either in the connector's **Tunnel OAuth configuration** setting or through split metadata, where the published documents carry tunnel hostnames. What a change requires depends on the method.

**A wrong value in Tunnel OAuth configuration.** The values are fixed after the connector is added. Two deserve a second look:

- **Authorization endpoint** must be the `https://` sign-in URL on the host and port that members' browsers use, either public or on the corporate network, like `https://sso.example.corp/authorize`. It can't sit under `tunnel.anthropic.com`.
- **Requested scopes**, with dynamic client registration, may contain only scopes that Claude registers: those in the MCP server's `401` response or, when it names none, those in `scopes_supported` of the protected-resource document. Anything else calls for your own OAuth client.

To correct a value, an Owner removes the connector under **Organization settings > Connectors** in claude.ai, after which each member connects again. The Owner needs the connector URL (tunnel hostname plus path), authentication settings, any client ID and the corrected values. They click **Add** or **Add connector**, choose the custom option (**Web**, if a type is requested), and fill in URL, name and authentication. They open **Advanced** where it exists, turn the setting on under **OAuth client** with OAuth as **Sign-in method**, enter the values, and click **Add**.

**Newly published split metadata.** Three cases apply:

- No connector yet: an Owner adds one with Tunnel OAuth configuration off.
- The setting is on: an Owner removes and re-adds the connector with it off, and members reconnect.
- Any other connector: wait 5 minutes, and Claude reads the metadata again at the next sign-in.